Handling customer support and sales inquiries for WooCommerce with AI is the job of one of the plugins in the Claude marketplace on claude.com. That plugin is named WooCommerce Customer Support by Chatway. It covers both kinds of incoming message, support requests and sales questions, and it does this work through Chatway conversations without reaching live orders directly.